Kwame, a graduate student who uses Claude to plan his thesis chapters, wondered aloud to a friend whether he would ever find out if a government asked Anthropic for his data. His friend guessed that such things always happen silently.

Anthropic's policy on government requests says otherwise. Anthropic gives users notice when their data is requested, so telling the user is the default. That default has limits that Kwame should know. Anthropic does not give notice when it believes that it is legally prohibited from doing so. Other rare exceptions also apply, including situations where a child is at risk of harm and cases of emergency.

The accurate reply to his friend is that Anthropic would tell him about such a request unless one of those exceptions applied.